**Send back exactly what arrived, and nothing invented**

Kofi's MCP (Model Context Protocol) client passes all outgoing strings through a cleanup helper that trims and reformats them. It also fills absent fields with empty strings. Both habits cause trouble when a server asks for more input and the client resends a call.

Multi Round-Trip Requests in the MCP 2026-07-28 specification sets two client rules for `requestState`, the opaque string in which a server encodes its context. When an `InputRequiredResult` contains `requestState`, the client MUST echo back the exact value when retrying the original request. When the result has no `requestState`, the client MUST NOT include one in the retry.

Kofi exempts the field from his cleanup helper, since clients MUST NOT modify it and servers that protect its integrity reject state failing verification. He also drops the empty-string default, so the field is omitted entirely when the server sent none.